A letter from a state prison reaches a criminal defense clinic. The writer's state conviction became final some months ago, and he asks whether a federal court can still hear his challenge. The student who opens it needs a rough sense of the clock before meeting her supervisor.

Anthropic's legal-clinic plugin (Claude for Law School Clinics) includes this deadline in its federal plausibility bands, which are approximate windows used to catch gross arithmetic errors. The statute of limitations for a § 2254 habeas petition is put at about 1 year from final state judgment or new fact/law, citing 28 USC § 2244(d), and the row notes that tolling rules apply.

The student therefore has to identify the triggering event and work through tolling herself. The plugin does not compute the date, and the citation is `[model knowledge — verify]` unless the supervisor has replaced it.